# `stream: true` and `speed` in Message Batches requests

`stream: true` and `speed` are Messages API parameters that Claude's Message Batches API does not support. Including either in a batch request returns a validation error.

| Parameter | Reason |
| --- | --- |
| `stream: true` | Batch results come back as a single file, not a stream. |
| `speed` (Fast mode) | Fast mode tunes synchronous latency, which doesn't apply to asynchronous processing. |